An architect at an insurance software company is planning a Claude Code plugin and needs to know which way messages flow on each kind of connection, and which kind treats every call as independent. The plugin-dev toolkit's comparison of MCP (Model Context Protocol) server types, in anthropics/claude-plugins-official, covers this in three rows:

| Feature | stdio | SSE | HTTP | WebSocket |
|---|---|---|---|---|
| Transport | Process | HTTP/SSE | HTTP | WebSocket |
| Direction | Bidirectional | Server→Client | Request/Response | Bidirectional |
| State | Stateful | Stateful | Stateless | Stateful |

Here stdio means a local child process that communicates over standard input and output, and SSE stands for Server-Sent Events. HTTP is the only stateless type, so it matches her need for independent calls. If she needed traffic in both directions, the comparison would point to stdio or WebSocket.